`code-quality-reviewer` is a sample code review agent, the first worked example in the plugin-dev AI-Assisted Agent Generation Template. It is saved as `agents/code-quality-reviewer.md`, with frontmatter that includes:

```markdown
model: inherit
color: blue
tools: ["Read", "Grep", "Glob"]
```

Its "When to invoke" list has two scenarios. In the first, the assistant has just written or modified code, and a proactive review runs before the task is declared done. In the second, the user explicitly asks for recent changes to be reviewed.